A business that bills customers through GoHighLevel and wants to handle collections from Claude needs several things: a view of outstanding balances and their age, a way to send bills and reminders, repeat billing, a check of incoming payments, and a record of cash or bank payments. The Claude plugin marketplace lists a MakeBox plugin that covers these tasks, with the user approving each invoice and reminder before it goes out. It is called Invoices & Payments for GoHighLevel.